During month-end close, an accountant looks up two transactions: one shows no tokens moving at all, and the other involves a token with no dollar price. The tres-tx-story skill from the TRES Finance plugin for Claude Code defines what Claude shows in each case.

TRES records each individual token movement as a child sub-transaction. When a transaction has no children, the skill shows only the header and adds the note "No asset movements recorded — the tx may be a failed or contract-only interaction."

When fiat values (the USD equivalents in each child's `fiatValue` field) are missing, the skill still shows the token amounts, leaves out the USD figures, and notes "USD value unavailable for some assets."